An engineer on a travel booking assistant draws a diagram of where request data goes. The assistant returns itineraries as JSON and calls a seat-reservation function with validated arguments. She has marked the whole request as gone once the response returns, but one part lasts longer.

With structured outputs on the Claude API, prompts and Claude's outputs are processed with zero data retention (ZDR), on a qualified basis with restrictions for Covered Models. The JSON schema is the part that lingers: it is temporarily cached for optimization, for up to 24 hours counted from its last use.

Two features in her assistant are affected. JSON outputs send the itinerary schema in `output_config.format`. Strict tool use, enabled with `strict: true` on the reservation tool, goes through the same grammar pipeline, so the same caching covers it. Her diagram should show both schemas as cached.